**I can see the Claude Tag settings but can't save a change. Why?**

*New to administering this. I changed a setting and got: "You don't have permission to change this setting. Your previous setting is unchanged." If I can open the page, shouldn't I be able to edit it?*

Opening the settings and changing a particular one are separate permissions. Your role lets you into the Claude Tag settings but doesn't cover the setting you tried to edit, and the earlier value stays in place. The error can appear at `claude.ai/admin-settings/claude-tag` or on the **Admin** tab of a channel's Configure page. To get the change made, ask an Owner of your Claude organization to do it.